manifest.json is a small file that a Claude data export sometimes delivers on its own. When it is the only thing that downloads, opening it reveals the links to the exported data. The user should stay signed in to the same Claude account, open one link at a time, and let each file finish downloading before moving to the next link.